A screenplay-feedback service splits long scripts into chunks sized for what each model can take in at once. Its developer, about to switch to AWS billing, has two worries: retuning the chunk sizes, and waiting weeks for new models to show up.

Claude Platform on AWS addresses both. A model's context window, the limit on how much it can work with in a request, is identical in size on Claude Platform on AWS and on the first-party Claude API. Limits are set per model, so chunk sizes tuned for `claude-opus-5-6` on the first-party API carry over for that same model.

On timing, new models typically launch on Claude Platform on AWS the same day as on the first-party Claude API. "Typically" is not a promise for every launch. Model IDs are also identical, so the same `model` string works on both.